Projections, scenarios and valuation are where new writing should be concentrated when an initiation report is assembled. The 6-8K words of company research already produced in Task 1 are not to be redone; they enter the final report almost verbatim, with reformatting and added charts as the only changes. Claude receives this direction from the Report Assembly reference for Task 5 of the initiating-coverage skill, which belongs to the equity-research plugin in Anthropic's anthropics/financial-services GitHub repository.